A farm-scheduling app asks its agent whether to irrigate, and the agent requests the local forecast from a function on the developer's server. The developer can see that request arrive in Python but is unsure how to hand the answer back and tie it to the right request.

In Claude Managed Agents (beta), such a function is a custom tool, and the request is an `agent.custom_tool_use` event. The event's `input` holds the arguments. The client runs the function with them and sends a `user.custom_tool_result` event:

```python
for event in stream:
    if event.type == "agent.custom_tool_use":
        result = get_weather(**event.input)
        client.beta.sessions.events.send(
            session.id,
            events=[
                {
                    "type": "user.custom_tool_result",
                    "custom_tool_use_id": event.id,
                    "content": [{"type": "text", "text": result}],
                }
            ],
        )
```

Here `stream` comes from `client.beta.sessions.events.stream(session.id)`. The link between request and answer is `custom_tool_use_id`, which is set to the `id` of the `agent.custom_tool_use` event. The result string travels inside a `text` block in `content`.